### Where do I look when yesterday's agent run misbehaved?

*A colleague says our Claude Managed Agents job gave a strange answer overnight. We kept no logs on our side, so is there anything left to inspect?*

Open the session viewer in the Console. Managed Agents sessions that were left in place after their run appear there, and they serve as your debugging record. Whether yesterday's run is available depends on what your code did when it finished. If it called `client.beta.sessions.delete(sessionId)`, the session was removed permanently and that record is gone. For future runs, leave finished sessions alone, and delete one only when its owner explicitly asks for that.